**Q: Beginner question. I wrote a `get_weather` function for Claude to use. How do I upload the function body to the Claude API?**

You don't. A client tool stays in your code base, and the request only describes it through a name, a description and an input schema. When Claude calls it, the Messages API response contains a `tool_use` block, and your application takes over. It reads `name`, `id` and `input` from the block, runs the matching function, and continues the conversation in a new request. With the Python SDK, where `response` is the message returned by `client.messages.create`, the dispatch can look like this:

```python
handlers = {"get_weather": get_weather}  # your own functions

for block in response.content:
    if block.type == "tool_use":
        output = handlers[block.name](**block.input)
```

Keep `block.id`, since the result that you return refers to it.